# Worked example: a path B line, with and without its prior model

Suppose a customer sends a drawing, and a different prior part, whose model the plant has on file, is named as the starting point. In the geometry estimate contract of the claude-for-manufacturing plugin, this is geometry path B. Had the drawing been a new revision of the same part, the line would be C2 instead.

**Case 1: the prior model is available.** The producer opens it, applies the drawing's changes and saves the result as a new document. The prior model is never overwritten. To confirm that, the producer reads the prior model's version again after the run and stops if it moved.

**Case 2: the prior model is unavailable.** The line falls back to C2, the path that generates a model from the drawing, and the estimate says so. `geometry_path` starts from the intake form's value but reflects any reclassification at `rfq-to-quote` step 7, so it names the path that actually ran.

| Field | Case 1 | Case 2 |
|---|---|---|
| `geometry_path` | `B` | `C2` |
| `origin` | `adapted_from_prior` | `built_from_drawing` |
| `base_model_ref` | the prior part's model and the version it was opened at | null |
| `cad_backend` | `fusion` | `fusion` |
| `document_ref` | the new Fusion document | the new Fusion document |

`base_model_ref` is filled on path B only and is null on every other path, a fallback included.

In both cases the model section must contain `origin`, `cad_backend` and `document_integrity`. The nullable `model_checks` field reports the bounding box and volume read back from the model beside the hand calculation used to check them, with units. On a hand-entered estimate, by contrast, `cad_backend` would be `none`, and `document_ref` and `generated_at` would be null.